**Q: What can come back from an MCP elicitation request?**

One of three actions. When an MCP server uses elicitation to show the user a form mid-tool-call, the response's action is `accept`, `decline` or `cancel`. With `accept`, the user submitted the form, and `content` is present and validated against the server's schema. With `decline`, the user explicitly said no. With `cancel`, the user dismissed the form, by pressing escape or clicking away. Neither `decline` nor `cancel` carries `content`. The elicitation reference of the `build-mcp-server` skill, in Anthropic's `mcp-server-dev` plugin, calls this the three-state response.